**Who Does What: The Go Tool Runner and Your Code**

Tool use with Claude involves a schema for each tool, a loop that runs the tool calls, and a final answer to read. `BetaToolRunner` in the Anthropic Go SDK (beta, through the `toolrunner` package) takes over much of this work, and it is recommended over a manual loop.

| Task | The SDK's part | Your part |
|---|---|---|
| Input schema | Generates it from `jsonschema` struct tags | Write the struct and its tags |
| Conversation loop | Runs it until Claude gives a final response | Call `RunToCompletion` |
| Final text | Returns a `*BetaMessage` | Narrow each content block |

**Schema.** The tagged struct below is all that a weather tool needs to declare a required `city` string with a description.

```go
type GetWeatherInput struct {
    City string `json:"city" jsonschema:"required,description=The city name"`
}
```

**Loop.** Given a `runner` created with `client.Beta.Messages.NewToolRunner`, a single call drives the whole exchange and returns the final message and an error.

```go
message, err := runner.RunToCompletion(context.Background())
if err != nil {
    log.Fatal(err)
}
```

**Final text.** `message.Content` is a `[]BetaContentBlockUnion`, a slice of union values that you narrow to a concrete type. Call `AsAny()` on each block and switch on the result. Write the case as `anthropic.BetaTextBlock`; the non-beta `TextBlock` is the wrong type here.

```go
for _, block := range message.Content {
    switch block := block.AsAny().(type) {
    case anthropic.BetaTextBlock:
        fmt.Println(block.Text)
    }
}
```

The loop returns to your column when a tool call needs a person's approval first, or when you want custom logging or conditional execution. Those are the cases for a manual loop.